An online tutoring company wrote a Python parser for the Compliance API Activity Feed with a hard-coded list of known activity types. Anything else is silently skipped. An admin records that the company accepts a risk on a security setting, and nothing shows up in the log store.

The likely culprit is the allowlist. A handler for the feed should pass through any activity `type` or field value it does not recognize. That covers Security posture activities, whose type is `org_security_control_attestation_updated` and whose fields include `control`, `action` and `status`, with values such as `directory_sync_enabled`, `attested` and `accepted_risk`.

In this Python sketch, `store` is the company's own function that writes to the log store. It keeps each whole activity and skips only duplicates:

```python
for activity in page["data"]:
    if activity["id"] not in stored_ids:
        store(activity)  # no check on type or field values
        stored_ids.add(activity["id"])
```